**Specification: a hand-written preview accumulator for Claude Managed Agents**

Claude Managed Agents (beta) can stream live previews of assistant text ahead of the final, buffered `agent.message`. An accumulator gathers the preview fragments and reconciles them with that message. The Python, TypeScript and Go SDKs ship a helper for the job. In the other SDKs the logic is written manually over the generated event types, and this language-neutral pseudocode defines it:

```
on event_start:
    previews[event.event.id] = empty entry

on event_delta:
    append event.delta.content.text
        to previews[event.event_id][event.delta.index]
    render the running text

on agent.message:
    remove previews[event.id]
    render event.content

on span.model_request_end:
    close every entry still in previews
```

**Rule 1: one key links everything.** The three lookups work because `event_start.event.id`, the `event_id` of every delta and the `id` of the buffered event always hold the same value. Fragments are stored by `(event_id, delta.index)`.

**Rule 2: parse the Managed Agents delta shape.** The `delta` object has `type: "content_delta"`, an `index`, and a `content` object of type `text`. An implementation ported from Messages API streaming looks for `content_block_delta` and does not carry over unchanged.

**Rule 3: keep the last handler.** If a turn hits an error or is interrupted, the buffered message may never come. `span.model_request_end` is delivered in those cases too, so it is where leftover previews get closed.

**Rule 4: instantiate per connection.** Each connection previews only the thread that it reads. A client with the session stream and two subagent thread streams open therefore runs three accumulators, each with its own `previews` map.